VectorDB is a class defined in `vectordb.py` in the classification evaluation of Anthropic's claude-cookbooks repository. The evaluation README describes it as necessary for RAG (retrieval-augmented generation). Promptfoo, the tool that runs the evaluation, can import prompts in many different formats. The cookbook writes its prompts as Python prompt functions in `prompts.py`, and using Python allows it to reuse the VectorDB class.